Both delays contain the number 2, which makes them easy to confuse. Two business days is the longest gap between an access to your data by Anthropic personnel and the matching event in your Activity Feed. Two hours is the longest gap between the feature turning on and the start of recording. These separate timings belong to Access Transparency, which records such access through the Compliance API.